**`decode-token` with `jq -re`**

Piping `self-hosted-runner decode-token` into `jq -re '.act.email // .act.sub'` gives a wrapper script the identity of whoever created the Claude Code session. The filter prefers the email address and otherwise returns the `act.sub` subject, which is `user:<id>` or `agent:<id>`. Use `-re`, not `-r`, so that a missing claim produces a non-zero exit. Plain `-r` prints the literal string `null` and exits zero, and the bad value passes downstream silently. This applies to self-hosted environments, in public beta on Team and Enterprise plans.

```bash
"$CLAUDE_RUNNER_CLAUDE_BIN" self-hosted-runner decode-token | jq -re '.act.email // .act.sub'
```